A nightly script on Tomás's build server calls `claude -p` in a fresh checkout, and the team's plugin catalog is never picked up. On his laptop the same repository works. The difference is folder trust in Claude Code.

The repository declares its marketplace (a catalog of plugins) under `extraKnownMarketplaces` in `.claude/settings.json`. In an interactive session, Claude Code registers that marketplace only after the contributor accepts the workspace trust dialog for the folder, which Tomás did on his laptop. A non-interactive `-p` run applies the entries in only two cases: the user already accepted trust for that folder interactively, or the folder's `hasTrustDialogAccepted` flag is set in `~/.claude.json`.

Tomás can start Claude Code interactively once in the server's checkout and accept the dialog, or he can set that flag for the folder.